**What did the July 10, 2026 update to Dreams add? Did it leave preview?**

*A coworker said it "went GA with new models," which sounded off to me.*

Your coworker is half right. The new models were real: on July 10, 2026, Dreams on the Claude Platform added support for Claude Fable 5 and Claude Sonnet 5. General availability wasn't part of it, as that announcement labeled Dreams a research preview. It still carried the research preview label on August 1, 2026, when Claude Opus 5 joined the supported models. If you're choosing between Claude Sonnet 5 and Claude Fable 5 for Dreams, both became supported on the same day.